A team maintains a warehouse management system written in C#. They want Claude to answer stock questions, and one developer has begun writing raw HTTP calls by hand. Another asks whether a supported library exists that would also fit their use of Microsoft.Extensions.AI.

The C# SDK is the official Anthropic SDK for calling the Claude API from C#, so the handmade wrapper is unnecessary. It supports tool use through the Messages API, which suits questions that require calling the team's inventory lookups. It also integrates with the Microsoft.Extensions.AI `IChatClient` interface, including function invocation, so the team can reach Claude through that abstraction. Managed Agents is supported as well, in beta. For direct calls, the entry point is `AnthropicClient`, found in the `Anthropic` namespace.